Suppose a principal on Claude Platform on AWS already holds the Safety Cases permissions, used to review messages that automated safety monitoring flagged, and an administrator adds an IAM `Deny` meant to cut off reads. If that statement lists only the `Get*` and `List*` wildcards under `aws-external-anthropic`, the principal keeps its Safety Cases access. The reverse case behaves the same way: allowing those wildcards grants nothing in the Safety Cases API. Neither pattern matches the three `RevealAccountComplianceReview` actions (`Cases`, `Notices`, `Item`) or `RespondToAccountComplianceReviewCase`.